`schema/draft/schema.ts` is the schema file that SEP-2577 edits. SEP-2577 is the Model Context Protocol (MCP) proposal, created 2026-04-14 and now Final, that deprecates Roots, Sampling and Logging. The edit adds `@deprecated` JSDoc annotations, which are tags inside code comments, to the capabilities and types belonging to those three features. It is an annotation-only change: no types, interfaces or union members are removed from the schema.